**Least privilege is our default, so I planned to give our self-hosted sandbox worker the read-only role on Claude Models on Google Cloud (Anthropic managed). Will that hold up?**

It won't. The read-only role, `roles/claude.viewer` (Claude Viewer), holds only the `get` and `list` permissions on workspace resources. A worker has to poll for work, which takes `environments.processWork`, and send tool results, which takes `sessions.update`. Viewer has neither permission, so Google Cloud IAM rejects those calls with HTTP 403.

Grant `roles/claude.user` (Claude User) or `roles/claude.admin` (Claude Admin) on the Google Cloud project. Each of these roles includes every permission that a self-hosted sandbox worker needs. Claude User is the narrower choice, because Claude Admin adds the permissions checked on your Anthropic organization, such as `externalKeys.*` and `usageAnalytics.list`.